**One Claude Code session, more than one channel**

Suppose you have installed both the Telegram and Discord channel plugins and want a single Claude Code session to receive messages from each. You name them both at launch, with a space between the entries:

```bash
claude --channels plugin:telegram@claude-plugins-official plugin:discord@claude-plugins-official
```

This works because the `--channels` flag, which opts research preview channels into a session, takes a space-separated list of plugins.